**Leaving the admin console for standard Claude Desktop**

Users who should run standard Claude Desktop, rather than the configuration from the Enterprise Admin Console or an earlier MDM or bootstrap profile, are moved with a profile made of standard Claude Desktop keys. That profile must identify the destination organization by its ID, which goes in `forceLoginOrgUUID`. Removing that key afterward reverses the move on releases from 2.37337.0 onward, since the device picks up the console's configuration again, with no prompt, the next time the app starts.